**Q: How do I check that my Instagram data is sound before reporting on it with Instagram Insights – Automations.app?**

Use instagram-insights-data-quality, the validation skill in the Instagram Insights – Automations.app plugin from the Claude marketplace. Its listing names five things that it validates: Instagram Insights exports, authorized API fields, permissions, freshness and metric definitions. Freshness refers to how current the data is, and metric definitions refer to what each number measures. The skill's subject is the data itself, while skills such as instagram-insights-audit and instagram-audience-growth deal with account performance. It is one of the plugin's nine read-only skills for professional accounts, which work from authorized exports or data already available in your host.